After rolling a dispatch plugin back to an older release, a taxi fleet's developer expects the "plugin updated" alert to fire. It stays quiet.

The alert listens for the wrong event. On a Claude Enterprise organization's Compliance API Activity Feed, three events cover the later life of a plugin:

| Event | When it is emitted |
| --- | --- |
| `claude_plugin_updated` | An existing plugin receives a newly uploaded version |
| `claude_plugin_served_version_updated` | The version that members are served changes |
| `claude_plugin_deleted` | A plugin is deleted on its own, through the Plugins API or in claude.ai |

A rollback or promotion via `POST /v1/organizations/plugins/{plugin_id}` changes the served version, so the second event is the one to watch. For removals, note the words "on its own": deleting a whole marketplace or removing a plugin by Git synchronization emits no per-plugin event.